**I always thought an interrupted tool call was simply dropped. Is that true for one cut off by pausing an agent on self-hosted Claude Managed Agents?**

It isn't. After you unpause and the session receives its next message, the interrupted call can run a second time, in a sandbox that has the same `/workspace`. A half-finished delete, for example, could be repeated against the files that remain there.

Archiving the session is what prevents the repeat, and it has two costs. You can't undo an archive. The session can also lose `/workspace` at the stack's next check, and that check can come at once, so stop the sandbox and copy the files you need before archiving.